Adspirer Marketing Analytics & Attribution, a read-only plugin for Claude, is presented in its marketplace listing as a way to ask what happened and why. The listing names the questions it handles: blended ROAS (return on ad spend) across channels, cost per acquisition by campaign, spend pacing against budget, trends week over week and month over month, and which channel actually drove the conversion.